The PostHog connector for Claude lists six insight tools on its Claude marketplace page: `insight-create-from-query`, `insight-get`, `insights-get-all`, `insight-update`, `insight-delete` and `insight-query`. Five of the names start with the singular `insight-`, while `insights-get-all` uses the plural. Building and managing insights is one of the abilities the listing describes for the connector.